A junior analyst, Aiko, receives an email in which a customer asks for a copy of his records. He has attached a passport scan, and an older thread about a billing dispute trails below. She is about to copy the whole thing into Claude.

The dsar-response skill in Anthropic's privacy-legal plugin (claude-for-legal repository) warns about this moment, because a Data Subject Access Request contains the data subject's personally identifiable information. Before pasting, users should confirm that their session and output storage meet their data-handling requirements. They should redact anything they don't need, and the skill names ID attachments and unrelated email threads as examples. They should also keep the subject's name out of filenames. Aiko drops the scan and the billing thread if she doesn't need them, then runs `/privacy-legal:dsar-response` with the trimmed text.